Priya runs people operations for a logistics company, and the staff survey has just closed. She has hundreds of free-text comments and a leadership meeting on Thursday. Her usual method is to color-code rows in a spreadsheet until patterns appear.

Claude Cowork fits this job. Claude Academy describes an HR use case called "Engagement survey to action plan," listed at 10 minutes, which turns open-text engagement survey responses into a People brief. That brief is a one-page readout with the top themes, supporting quotes and a 30-day action plan.

Priya puts the raw survey CSV, the org roster and last cycle's brief into one folder on her machine and points Claude at it. She then asks for the top three themes, two or three supporting quotes per theme and a draft 30-day action plan for each, with no quote attributed to an individual.